**Worked example: tuning Claude Tag for one channel**

Priya leads a sales operations team that uses Claude Tag, which is Claude working in the company's Slack channels. She is a member of both the `#sales-ops` channel and the company's Claude organization. She wants a weekly pipeline summary, and she wants the channel set to mention-only.

*The weekly summary.* Priya hands the summary to Claude Tag as standing work, talking to it in the channel to set up a Monday-morning routine. Claude Tag runs such work on its own, so the report is posted before anyone on the team opens Slack.

*The participation setting.* She finds one of Claude's replies in `#sales-ops` and follows the `Configure` link in its footer. The `How Claude participates` choice on that page decides whether Claude Tag is ambient or mention-only, and she sets the channel to mention-only. On the same page she adds written instructions, which further shape how Claude Tag behaves. The page also covers the channel's plugins. These edits affect `#sales-ops` alone.

*Where this route is closed.* Priya's colleague works in a Grid-shared channel, which has no `Configure` link. Member edits to the page can also be blocked by an Owner or a Claude Tag admin.

*The admin route.* Each channel's `How Claude participates` choice also appears on the Claude Tag admin page, under Organization settings › Products. An Owner changes that page, and on Enterprise a Claude Tag admin can manage most of it. When Priya later asks about the default model, she learns it is set there per scope, alongside access, custom instructions and where Claude Tag may operate.